**Inline `mcpServers` in a Claude Code subagent and workspace trust**

Inline `mcpServers` are MCP server definitions placed in a subagent's frontmatter. When the subagent comes from the repository or from an `--add-dir` directory, Claude Code doesn't use those servers before the folder is trusted. A `claude -p` or SDK session in a never-trusted folder ignores them. So does an interactive terminal session in which only a parent folder is trusted, and Claude Code presents no trust dialog for them there.